**One grant per request in your authorization server's log**

A log that records a new grant for every request from Claude Tag's federated agent access points to the lifetime in your authorization server's token response. Claude performs a fresh exchange each time when that lifetime is absent, under 5 minutes, or over 1 day. A proper response is JSON containing `access_token`, with `token_type` set to `Bearer` if included at all, and a lifetime between those limits in the `expires_in` field.